**Q: My understanding is that the 1099 packet won't print contractors' Social Security numbers but can show a business's EIN. Correct?**

Correct. The tax-season-organizer skill in Anthropic's small-business plugin tells Claude never to reproduce a contractor's SSN, or a full bank or card number, in any of three places: the accountant packet, the chat, or a rendered page. A business EIN on a 1099 is the one designed exception to that rule, and the skill points to the plugin's shared file `../../shared/personal-data.md` for it.